`/web-setup`, the Claude Code CLI command that connects GitHub for cloud sessions using your GitHub CLI (`gh`) token, reacts to two existing states. When GitHub was already connected in the browser, the command warns that continuing will replace that connection for your cloud sessions. When the GitHub CLI is missing from the machine or isn't authenticated, Claude Code opens the browser onboarding flow instead of connecting from the terminal.